Anthropic's Usage and Cost Analytics API, in beta, covers several reporting jobs. It attributes cost and token usage to a workspace, API key, model, service tier, or the identity that made each request. It ranks results by tokens, requests or cost to reveal the heaviest consumers. It splits results into daily, hourly or per-minute buckets to form a time series for dashboards and finance reports. One more job applies to Claude Enterprise organizations: chargeback by claude.ai project and project tag.